A successful save does not prove that Transcripts (readable copies of a Claude prompt and response) and Safety Cases will reach a bucket. They might never arrive if that bucket differs from the one holding the workspace's encrypted safety data. In Enterprise Frontier Safeguards, which is in beta, plan on a single bucket: for a workspace that uses both settings, point **Safety Case and Transcript storage** at the bucket chosen under **Sealed Safety Data storage**.